# Reading `skills` error messages in the Claude Agent SDK

The `skills` option on `query()` lists the skills (`SKILL.md` files on disk) that Claude can invoke. Problems with that list show up in two places: as an exception from the SDK, or as a Skill tool response during the session.

## "wildcard-suffix names are not allowed"

This is an SDK exception for an invalid entry, and it states the rule that was broken. In TypeScript (0.3.221 and later) it is an `Error`. Passing `skills: ["docs:*"]` throws:

```text
Invalid skill name "docs:*": wildcard-suffix names are not allowed; list each skill by its exact name.
```

In Python (0.2.129 and later) it is a `ValueError`. Passing `skills=["docs:*"]` raises:

```text
ValueError: Invalid skill name 'docs:*': wildcard-suffix names are not allowed; list each skill by its exact name.
```

TypeScript wraps the name in double quotes and Python in single quotes. Replace the entry with exact names.

## "Skill names must be non-empty strings"

One entry in the list is empty. On the same versions, the TypeScript message reads `Skill names must be non-empty strings.` with a final period, while the Python message reads `Skill names must be non-empty strings` without one. Remove the empty entry.

## "is not in this session's skills allowlist"

The full text is `Skill <name> is not in this session's skills allowlist`. Unlike the first two messages, it comes from the Skill tool, and it appears when Claude tries to invoke a skill missing from your list. Either add that name to `skills` or dispatch the skill yourself by putting `/<name>` in a prompt.